After cloning the GitHub repository anthropics/claude-cookbooks, a data analyst opens the `patterns/agents` folder. The README names several agent workflows, but he wants to know where the worked examples are and what format they take.

The Building Effective Agents Cookbook, which this folder holds, gives its detailed examples as Jupyter notebooks, files that end in `.ipynb`. Its Getting Started list links each title to a file. Three of them are:

- Basic Workflows: `basic_workflows.ipynb`
- Evaluator-Optimizer Workflow: `evaluator_optimizer.ipynb`
- Orchestrator-Workers Workflow: `orchestrator_workers.ipynb`

The README itself only lists workflow names and links, so the notebooks are what he should open. All three are directly inside `patterns/agents`. The repository's main README adds that a Claude API key is needed to make the most of the examples.